**A new Agent Proxy key is not the whole fix**

Secrets and OAuth sign-ins saved for sessions also need attention when the key of a Claude Code self-hosted Agent Proxy may have leaked. The ones in scope are those applying to sessions in that key's environment. They sit in two places: Claude Tag bundles that apply to those sessions, and connectors that reach them but were added with no bundle. Each credential gets rotated at its issuing service, after which you store the new value or sign in once more. The leaked-key response calls this step rotating saved credentials.